A reminder that should apply now and stop being visible to the model after a later user message arrives has a dedicated form in the Claude API. The application adds an entry to `messages`, gives it the role `"system"`, and sets `clear_at` to `"next_user_message"`. An entry built this way is called a turn-scoped system message. The feature is a beta one, and using it requires the beta header `mid-conversation-system-clear-at-2026-08-21` on the request.